If one team in a Claude Enterprise organization should start conversations on a different model while everyone else stays on the recommended default, the admin sets a custom role default for that team's role. It wins over the organization default, which is the broader setting covering all members. Custom roles affect only members whose role is set to "Custom"; people with the User, Admin, or Owner roles take their starting model from the organization setting.